**`tmpfs` mounts for agent workspaces**

A `tmpfs` mount exists only in memory and is cleared when the container stops. It provides an ephemeral writable workspace for a Claude Code or Agent SDK agent that runs in a container. This command combines `--read-only` with two `tmpfs` mounts, one at `/tmp` with `size=100m` and one at `/workspace` with `size=500m`:

```bash
docker run \
  --read-only \
  --tmpfs /tmp:rw,noexec,nosuid,size=100m \
  --tmpfs /workspace:rw,noexec,size=500m \
  agent-image
```

Files that the agent writes to these locations do not persist.